The AI Contribution Policy of the Model Context Protocol (MCP) project gives two sample disclosures of AI assistance. The brief one reads "This PR was written primarily by Claude Code.", where PR means pull request. The more detailed one reads "I consulted ChatGPT to understand the codebase but the solution was fully authored manually by myself." Each sample names the tool and shows how far its help went, which matches the rule that a disclosure must cover the extent of AI use.